To subscribe to meeting events in a React app and later remove those listeners, pair every `on()` call with an `off()` call that receives the identical handler function. Subscriptions for `connection-change` and `user-added` go inside a `useEffect` whose dependency array is empty, guarded by an early return if the client ref holds nothing, and the unsubscriptions go in the function the effect returns.

```tsx
useEffect(() => {
  if (!clientRef.current) return;
  // handleConnectionChange and handleUserAdded are defined here
  clientRef.current.on('connection-change', handleConnectionChange);
  clientRef.current.on('user-added', handleUserAdded);

  return () => {
    clientRef.current?.off('connection-change', handleConnectionChange);
    clientRef.current?.off('user-added', handleUserAdded);
  };
}, []);
```

This is the pattern for Zoom Meeting SDK Web Component View given in `zoom-meeting-sdk-web-component-view`, a skill of the partner-built Zoom plugin in anthropics/knowledge-work-plugins.